**My understanding is that `auto` ignores web pages and tool output completely, so bad content there can't affect permissions. Correct?**

Only partly. In Claude Managed Agents (beta), the `auto` permission policy has the server evaluate each tool call, weighing your intent (what you asked for). Tool results, fetched webpages, MCP server responses, and messages between session threads are not counted as your intent. The server can still read them as part of the session, however, and their content can influence a later decision.

Conditions are one concrete route. Suppose your `user.message` event says to delete a build folder only if the tests pass. A tool result can serve as evidence that the condition is met, so a false "tests passed" result can lead the server to allow the deletion.